**Side by side: lever order with and without an eval**

Cost reduction for a Claude-powered app follows one of two procedures. The deciding question is whether the app has an eval, meaning a test set that measures output quality. A lever is anything that can be changed to lower cost, such as the model or the effort setting.

| | Eval available | No eval |
|---|---|---|
| Procedure | Eval-driven search | Fixed checklist |
| First concern | Caching health | Caching |
| Model choice | Explored early, jointly with effort | The final item |
| Reasoning | The eval can detect that a stronger model at lower effort is cheaper | A model swap is the riskiest change |

The eval-driven search aims for lower cost at equal-or-better quality. The no-eval checklist runs in this sequence: caching, input trim, agent-loop hygiene, output, batch, effort, and then model.

The two procedures place the model in different positions deliberately. When quality can be scored, a team can try a combination of model and effort and learn whether it holds quality while costing less. That makes the model × effort walk, a step-by-step move through such combinations, worth doing near the start. When quality cannot be scored, the same swap carries the most risk of any lever, so everything else is tried before it.

Within the eval-driven search, the sequence is also fixed for a reason. Each step occupies its position because postponing it would corrupt or waste the steps in between. A team that compares models first and inspects caching afterward, for example, may have collected cost figures it cannot use.